**Round-tripping `pause_turn` responses**

`pause_turn` is a Messages API stop reason that, in the Claude Cookbook agentic search loop, marks a checkpoint after a batch of in-sandbox tool calls. The Python loop continues by sending another request. Before doing so, it stores the code-execution container ID so sandbox state survives, appends the assistant content, and trims history from before the last server-side compaction with the cookbook helper `truncate_to_last_compaction`.

```python
if getattr(response, "container", None) is not None:
    request["container"] = response.container.id
messages.append(
    {
        "role": "assistant",
        "content": [b.model_dump(exclude_none=True) for b in response.content],
    }
)
messages[:] = truncate_to_last_compaction(messages)
```